The shared personal-data file of Anthropic's small-business plugin, `small-business/shared/personal-data.md`, says customer contact details go only where a skill's step sends them. It names two destinations: the CRM of record, or the draft addressed to that customer. The details never go into a shared channel post or into an artifact meant for a wider audience.